**From my laptop, what are the steps to end a self-hosted session in Python?**

*I have the environment ID and nothing else. This is Claude Managed Agents.*

You also need the ID of the session's work item. Get it from List Work Items, which takes the environment key as `Authorization: Bearer $ANTHROPIC_ENVIRONMENT_KEY` and rejects your organization API key. Next, set `ANTHROPIC_WORK_ID` to that ID yourself, because outside the worker host it isn't set automatically. Then make the beta stop call with your organization API key:

```python
import os

import anthropic

client = anthropic.Anthropic()

work = client.beta.environments.work.stop(
    os.environ["ANTHROPIC_WORK_ID"],
    environment_id=os.environ["ANTHROPIC_ENVIRONMENT_ID"],
)
print(work.state)
```

By default the item moves to `stopping` and becomes `stopped` once the worker confirms the shutdown.